**`evaluated_permission` of `deny` on a custom tool call**

`deny` on a Claude Managed Agents `agent.custom_tool_use` event tells the client to do nothing. The tool is not run and no `user.custom_tool_result` is sent, because the server answers the call itself. A Python loop reading `client.beta.sessions.events.stream` can therefore handle only the `"allow"` and `"ask"` values of `evaluated_permission` and let denied calls pass by without a branch of their own.